Kofi limits memory for tool commands on his Linux box with `CLAUDE_CODE_TOOL_MEMORY_LIMIT`. He also relies on a language server and an MCP server, and he wants the limit aimed at runaway commands while those two kinds of helper stay outside it.

Claude Code v2.1.246 or later, on Linux and WSL, reads `CLAUDE_CODE_TOOL_MEMORY_CGROUP_EXCLUDE` for this. It takes a comma-separated list of process kinds to exclude from the tool memory cap, such as `mcp` or `lsp`:

```bash
export CLAUDE_CODE_TOOL_MEMORY_LIMIT=4G
export CLAUDE_CODE_TOOL_MEMORY_CGROUP_EXCLUDE=mcp,lsp
claude
```

Two special values replace a list. `none` caps every kind of process, and `all-new` caps only Bash, PowerShell, and Monitor tool commands. Those three can't be exempted, because Claude Code keeps them under the cap whatever Kofi lists.